A developer at an engineering consultancy wrote a deploy pipeline for Claude Enterprise plugins. It treats every HTTP `400` as a malformed upload and tells the plugin's author to fix the package. Authors have begun to complain that packages which deployed last week are now rejected unchanged.

The pipeline should read `error_code` in the Plugins API response as well as the status. Two codes, `cmek_key_disabled` and `cmek_key_network_blocked`, arrive with status `400` and carry the same meaning: the organization's customer-managed encryption key, which the organization controls itself, is unavailable. Neither code points to a fault in the package.

A separate branch for those two values solves the misrouting. It sends the alert to whoever looks after the key and holds the upload until the key is restored, which clears both errors. For an error code that the pipeline does not recognize, it should act on the status.